Not every 401 from the Claude Compliance API traces back to a Compliance Access Key or an Admin API key. One request can go out without any key and still receive that status, because an access token stands in as its credential. If that token is revoked, expired or invalid, the response is a 401 error. The request that works this way is the flagged message read that sends an access token.